**If the app holds no Claude key at all, who authenticates the call? Trying to understand the proxy option before I commit to building it.**

Your server does. In the `.proxied` auth mode of Claude for Foundation Models, the beta Swift package for Apple's Foundation Models framework (OS 27 betas), the flow has three steps:

1. The app sends a standard Messages API request to the relay whose address you set as `baseURL`.
2. The relay attaches `Authorization: Bearer <credential>`. The credential is either a Workload Identity Federation access token or a Developer API key.
3. The relay forwards the request to `https://api.anthropic.com`.

Since the credential is added server-side, the production app contains no Claude API key. App Attest is the alternative for shipping without a back end.